Complexity limits and JSON Schema limitations are the two boundaries on what Claude API structured outputs accept. Inside them, a developer describes the desired response in standard JSON Schema. A schema that fits within both still has a time cost to consider for JSON outputs (`output_config.format`): the API compiles it before Claude runs, and for a large schema that compilation can add latency to the request.